**Q: What does `limits.model_call_timeout` default to, and does anything outside the server have to know about it?**

In self-hosted Claude Managed Agents, `limits.model_call_timeout` is 20 minutes by default. Systems outside the server need to match it when streaming is off: raise the read timeout on your model gateway (the service that your server's model calls pass through) and on the gateway's proxies to the same value.

For an unchanged server, that means 20-minute read timeouts on the gateway and on each of its proxies. If you set `limits.model_call_timeout` to something else, use your value instead. Streaming is off only when the server uses the `gateway` provider with `inference.gateway.streaming` off, which is the default for the `bedrock-invoke` and `vertex-raw-predict` formats.